Amara wrote a custom skill for Claude Code that formats her team's release announcements. In the list of commands, its entry showed nothing but the first heading of her file. She retyped the heading and restarted, with no hint of what was wrong.

That symptom can mean that Claude Code couldn't read the skill's frontmatter, the block of fields at the top of the file. Before version 2.1.359, a skill or command in that state only showed its first heading. Claude Code 2.1.359, released on January 5, 2027, improved both the `/` menu and `/help` to say when a skill's or command's frontmatter couldn't be read.

Amara confirms her version with `claude --version`, then types `/` or runs `/help` and finds her skill. If the entry reports unreadable frontmatter, the frontmatter is the part of the file to fix.